`hiring-review` is a skill in the employment-legal plugin of Anthropic's claude-for-legal GitHub repository. It reviews an offer letter together with any restrictive covenants in it, and a jurisdiction check is part of the review. The user invokes it as `/hiring-review` and supplies either an offer letter file or a description of the hire. Its description says to use it when someone says "review this offer", "can we use a non-compete here", "check this offer letter" or "hiring in [state]", or attaches an offer.